Camille, a marketing analyst, created a few custom skills and commands for Claude Code, and some of them never show up. She finds two notices that explain it:

```
Not loaded: rename <path>, then restart — its name uses "<name>", a name reserved for the skills synced from your claude.ai account
N skill or command names refused: run with --debug to see which ([names]), rename, then restart
```

The first means that Claude Code refused to load the item at `<path>` because its name uses a name reserved for the skills synced from her claude.ai account. She renames that item and restarts Claude Code. The second gives a count of refused skill or command names. For that one, she runs Claude Code with `--debug` to see which names were refused, renames them, and then restarts.